Lena, a site reliability engineer, has Claude Code draw up a plan before touching her deployment scripts. During that planning she wants to see and approve the shell commands herself, without a classifier judging them.

The Boolean setting `useAutoModeDuringPlan` governs this. It appears in `/config` as **Use auto mode during plan** and decides whether the auto mode classifier reviews shell commands in plan mode. The default is `true`, which behaves the same as leaving it unset: when auto mode is available, the classifier can review shell commands while Claude plans. With `false`, Lena gets a permission prompt for every command outside the built-in read-only set.

```json
{
  "useAutoModeDuringPlan": false
}
```

The key goes in user, local or managed settings. Cloud sessions can ignore a `false` that sits in a user or local file.